Claude in Slack, the integration that adds Claude to a Slack workspace, maintains the same security standards and privacy settings as the user's Claude account, according to Anthropic's October 1, 2025 announcement. Anthropic also stated that Slack conversations follow the retention policies and security settings of the user's organization.